**Directory group changes with a Claude Desktop bootstrap server**

A Claude Desktop bootstrap server is an HTTPS endpoint that authenticates each user and returns that user's configuration. When it maps directory groups to configuration profiles, a group change in the directory needs no profile re-push to devices. The app picks up the move at its next refetch from the server. Fetching and applying are separate steps, however: the new configuration takes effect only when the user's app next launches.